**My report crashes parsing a date on the marketplace we upload into by hand. All three sync fields are empty. Bug?**

That is expected behavior in the Claude Enterprise Plugins API. Look at the marketplace's `source`. When it is `manual`, nothing is ever synchronized from a repository, so no attempt takes place and `sync_status` stays `null` permanently.

The two companion fields follow a broader rule: on any marketplace that is not synchronized, `last_sync_ended_at` (the finish time of the latest attempt) and `last_sync_read_sha` (the commit that attempt read) are both `null`. Declare all three fields nullable in your report, and skip the date parsing when the value is missing. For `manual` marketplaces you can leave out the sync columns altogether.